**Giving a legal or finance team plugins without building them**

An owner whose finance or legal staff need Claude plugins can draw on collections that Anthropic provides. On a Team or Enterprise plan with Cowork and Skills turned on, the path starts at the "Marketplaces" tab in Organization settings > Plugins & skills and runs through "Add," "Add marketplace," and "Browse Anthropic sources." Clicking "Add" beside an entry makes it appear for the whole organization. Entries are labeled with plain names such as "Knowledge Work," not repository slugs. These collections are the Anthropic-built marketplaces.